The advisor tool pairs a faster, lower-cost executor model with a higher-intelligence advisor model that supplies strategic guidance mid-generation. It is available on three platforms: the Claude API, Claude Platform on AWS, and Claude Models on Google Cloud (Anthropic managed). Its status is beta on all three of them.